An HR coordinator is automating onboarding in Notion. Under the team's main page, each new hire should get a page of their own, and the team also needs a task tracker there. He has seen such items listed among a page's blocks and assumes that he can append them like paragraphs.

The Notion API reference in Anthropic's claude-tag-plugins repository (notion-api skill) says otherwise. The `child_page` and `child_database` blocks carry `{title}` and are read-only markers. The real objects are made through their own endpoints. A child page is created with `POST /pages`, using a `page_id` parent:

```json
{"type": "page_id", "page_id": "..."}
```

A child database is created with `POST /databases`, whose body is `{parent:{page_id}, title, initial_data_source:{properties}}`. Those `properties` must include exactly one of type `title`.